**Q: I found a file called evaluation.md inside Anthropic's mcp-builder skill. What is it for?**

That file is the MCP Server Evaluation Guide, located at `skills/mcp-builder/reference/evaluation.md` in the `anthropics/skills` GitHub repository. It explains how to create comprehensive evaluations for an MCP server, meaning a server that supplies tools for a large language model (LLM) to call. The evaluations it describes test one thing: whether an LLM can use your server effectively to answer realistic, complex questions when the server's tools are all it has. The guide sets out requirements for the questions, requirements for the answers, and an XML format for recording each question together with its expected answer.